# How to Set Up and Run the copilot-kit-ag-ui Quickstart

The copilot-kit-ag-ui quickstart in the anthropics/claude-quickstarts repository is a finance assistant chat app that connects a Claude Managed Agent to CopilotKit. It is provisioned with the `ant` CLI, version 2.0 or later.

```sh
npm install
ant apply --yes agents environments
npm run dev
```

**1. Install.** The project's `package.json` pins one `rxjs` version through `overrides`, so the whole workspace shares a single copy. The AG-UI client and the CopilotKit runtime exchange RxJS observables, and two copies in the tree can break `instanceof` checks.

**2. Provision once.** `ant apply` works from two files. In `agents/financial-assistant.md`, the frontmatter is the agent's configuration and the prose is its system prompt. `environments/financial-assistant.yaml` describes the container. The `--yes` flag is for cases where no terminal is available for the confirmation prompt.

**3. Run.** `npm run dev` starts the server on :8787 and the web app on :5173. The function `loadAgentIds()` in `server/src/resources.ts` reads the agent, with its version, and the environment from `claude-lock.json`. When that lockfile is absent, it uses `ANTHROPIC_ENVIRONMENT_ID`, `ANTHROPIC_AGENT_ID` and `ANTHROPIC_AGENT_VERSION`.

**4. Update the agent.** After you edit `agents/financial-assistant.md`, a bare `ant apply --yes` publishes the new version. Restart the server to pin it.

**5. Build and check.**

```sh
npm run build
npm start
npm run typecheck
```

`npm run build` writes the frontend to `web/dist`. `npm start` runs the server without watch and serves `web/dist` if it is present. `npm run typecheck` covers both workspaces. There are no tests in the project, so verify a change by running the app.